**Q: The response for removing a user in Anthropic's organization API has both `id` and `user_id`. I figured `id` must be some separate identifier for the deletion record. Should I be storing both?**

No, they are not separate identifiers. In the `UserRemoveResponse` object of Anthropic's organization Users API, both `id` and `user_id` are strings holding the ID of the User, and `id` always has the same value as `user_id`. The `id` field is marked deprecated, with the note "Use `user_id` instead; `id` always has the same value." Read `user_id` in new code, and switch any existing code that reads `id` over to `user_id`. Because the two values always match, storing both gives you no extra information.